Tagging a claude.ai project with a Claude Enterprise project tag (beta) takes four steps. First, look up the tag key, the category such as `cost_code`. Second, add your value, such as `CC-4410`, to the tag key's list if the key needs it. Third, find the project's ID. Fourth, set the tag through the Admin API. Reports then count the project's usage under that value.